To have Anthropic bill for the Claude usage that happens inside Linear, a customer links its Claude Platform organization in Linear. This option is open if Anthropic already bills that organization directly. The arrangement is called linked billing, and Linear's Claude Marketplace listing marks it as beta. Linear is a product development system powered by Claude.